An event ticketing back office has a panel listing the seating plans available to its Claude assistant. Plans are uploaded with a short lifetime, yet ones that lapsed last week still show in the panel, and choosing them leads to failed requests.

The Files API on Claude Platform keeps the record of an expired file for a while. After a file reaches its `expires_at` timestamp, its metadata stays readable at `GET /v1/files/{file_id}` for up to 30 days, with `expires_at` in the past. During that window the file also continues to appear in list responses.

The developer has two remedies. She can filter the panel by comparing each file's `expires_at` to the current time. She can also call `DELETE /v1/files/{file_id}` on an expired file, which removes its metadata immediately without waiting out the 30 days.